# Copyright and patent grants compared: Anthropic SDK for Rust Individual CLA v2.2

A Contributor who signs the Individual Contributor License Agreement (CLA) v2.2 for the Anthropic SDK for Rust grants two licenses. Both go to Anthropic, PBC and to recipients of software it distributes. "The Work" below means the products that Anthropic, PBC owns or manages.

| | Copyright license | Patent license |
|---|---|---|
| Location | Section 2 | Section 3 |
| Common terms | Perpetual, worldwide, non-exclusive, no-charge, royalty-free | Perpetual, worldwide, non-exclusive, no-charge, royalty-free |
| Revocability | Irrevocable | Irrevocable except as section 3 states |
| Permitted acts | Reproduce, prepare derivative works of, publicly display, publicly perform, sublicense, distribute | Make, have made, use, offer to sell, sell, import, otherwise transfer |
| Object of those acts | The Contributions and such derivative works | The Work |

The patent grant carries a limit on scope. It applies only to patent claims that the Contributor can license and that are necessarily infringed by the Contribution alone, or by the Contribution combined with the Work to which it was submitted.

It also carries a termination rule. An entity may institute patent litigation against the Contributor or any other entity, alleging that the Contribution or the Work constitutes direct or contributory patent infringement. If it does, any patent licenses granted to that entity under the agreement for that Contribution or Work terminate as of the date the litigation is filed. A cross-claim or counterclaim in a lawsuit counts as such litigation.

Beyond what is licensed, the Contributor reserves all right, title and interest in the Contributions, and the agreement leaves unchanged the Contributor's rights to use them for any other purpose.